The Keswick Drives memory entry, a sample file about a fictitious company in Deal Desk (Anthropic's Claude Managed Agents workshop), records a past deal as a short note in three parts. The outcome comes first: the deal is marked PASSED (2025). A "Why" follows, explaining that 38% of revenue came from one automotive customer whose contract was up for renewal in 11 months, and that management couldn't explain the renewal probability above "we think it's fine." The note ends with a "Lesson":

```
Lesson: customer concentration >30% with near-term renewal = automatic HOLD
until renewal clears, regardless of multiple.
```